A support team lead at an online retailer changed one of an agent's custom tools outside Terraform so that it asks before acting. The next day, the platform engineer's plan shows that tool going back to `always_allow`, though nobody edited the file.

This follows from how the Anthropic Terraform provider has behaved since version 0.2.0. On `anthropic_beta_agent`, a custom tool with no `permission_policy` gets `{ always_allow = {} }`. Terraform plans, sends and saves that value, and the plan shows it. A policy set elsewhere therefore appears as a difference to undo.

There are two ways to keep the lead's change. The engineer can write it on the tool in the configuration:

```hcl
permission_policy = { always_ask = {} }
```

Or he can list the policy under `ignore_changes`. With neither, each next plan shows it returning to `always_allow`.